To move page content up, down, left or right from a particular point in the browser viewport, a call in the Claude Messages API's browser toolset supplies two things: a direction and a pixel position. The direction goes in `scroll_direction`, and the position goes in `target`, which has to be a `BrowserCoordinateTarget`. These fields make up the core of `BrowserScrollInput`, the input of the tool named `scroll`.

```json
{
  "scroll_direction": "left",
  "target": { "type": "coordinate", "x": 120, "y": 80 }
}
```